# The layers of the Zoom Meeting SDK integration for React Native

A React Native app that uses the Zoom Meeting SDK passes through several layers between its interface and the platform's native SDK. The Zoom plugin for Claude, a partner-built plugin in the anthropics/knowledge-work-plugins GitHub repository, describes five of them.

The chain begins with the React UI. Next comes `ZoomSDKProvider`, followed by the JS wrapper, `ZoomSDK.ts`. The wrapper leads to the native bridge, which is named `RNZoomSDK`. The final layer depends on the platform: it is MobileRTC on iOS and ZoomSDK on Android. The four layers ahead of it carry the same names in the plugin's description whichever platform the app runs on.

`ZoomSDKProvider` sits directly after the React UI in this chain, and it also has first place in time. The opening step of the plugin's recommended runtime flow is for the app to bootstrap and wrap its tree with `ZoomSDKProvider`.

Later in the flow, the user chooses how to enter a meeting, and the call depends on the role. Participants use `joinMeeting`. Hosts use `startMeeting`, which the plugin pairs with a ZAK; it lists the ZAK for the host path only. After either call, the next step is the same: the native Meeting SDK UI/session runs.